**I've got the `skill_01...` ID from creating my Skill, but pinning wants some other ID. Where is it hiding?**

A custom Agent Skill has a `skill_id`, and each of its versions has a separate version ID. You can get the version ID from the response when you create a version, or from the List Skill Versions API. With the Anthropic Python SDK, `client.skills.versions.create(...)` returns an object whose `id` is the value to use.

The pinned entry in a Claude Messages request's `container` looks like this:

```json
{"type": "custom", "skill_id": "skill_01AbCdEfGhIjKlMnOpQrStUv", "version": "skver_01AbCdEfGhIjKlMnOpQrStUv"}
```

A Skill version ID is always a string. Put quotes around it in JSON or YAML, even when the value looks numeric.